slack-mcp is an MCP server that allows Claude to do two things in Slack: post messages and reply to specific threads. MCP stands for Model Context Protocol, which Claude Code supports through a built-in client. In a development workflow, a Slack server can be used to notify a team when work is complete.